**Worked example: reviewing a retyped attribute in the Anthropic Terraform provider**

Suppose a pull request to anthropics/terraform-provider-anthropic changes a resource attribute from a string to a number and changes the resource's `id` format. Its title carries a `!` and its description a `BREAKING CHANGE:` note. It includes no state migration. A reviewer following the repository's REVIEW.md reasons as follows.

*The retype.* Terraform's state file keeps every value the old provider returned. On the next plan Terraform hands those values to the new provider, decoded against the new schema. With no schema `Version` bump and no `StateUpgrader`, the decode can fail for every existing resource, or produce something else. Partial repairs have their own failures: raising `Version` without an upgrader from every earlier version fails the decode outright, and an upgrader that drops or reinterprets a value corrupts state quietly.

*Who else is affected.* Root outputs read these stored values, and so do the `terraform_remote_state` consumers behind them. A renamed or retyped attribute therefore breaks configurations that never mention the resource.

*The `id` change.* With a new `id` format, `Read` misses the resource. It falls out of state and gets created a second time. Had the import ID format changed as well, `import` blocks and runbooks would break.

*The declaration.* The `!` and the `BREAKING CHANGE:` note do not lower the severity, because a declared break costs Terraform users just as much as an undeclared one. Each break gets the same blocking finding it would otherwise get, and the reviewer spells out the compatible alternative. The maintainers may still decide to ship a break. That decision is theirs, and the role of review under REVIEW.md is to make sure it is never the easy path.